**Design note: model choice for a Python Agent SDK service**

**Primary model.** Our service runs Claude Agent SDK sessions, and we set `model` explicitly. Without a selection from that option, from settings or from the environment, a new session would start on Claude Code's default model. The option accepts a model alias or a full model name, and we use `claude-fable-5`. For jobs where speed and cost matter most, the same option can select a smaller model.

**Backup model.** We also set `fallback_model` (`fallbackModel` in TypeScript), which names the model that takes over when the primary is overloaded or unavailable.

```python
from claude_agent_sdk import ClaudeAgentOptions

options = ClaudeAgentOptions(
    model="claude-fable-5",
    fallback_model="claude-opus-5",
)
```

The switch is temporary. Each user turn begins with a retry of the primary, so a session goes back to `claude-fable-5` after the outage ends.

**More than one backup.** The option takes a comma-separated list in Python and TypeScript alike, for example `"claude-opus-5,claude-sonnet-5"`, subject to a cap on the chain. Anyone porting this service to TypeScript should keep the fallback different from `model`, since an equal value throws an error at startup there.

**Sampling and output parameters.** We considered setting `temperature`, `top_p` and `max_tokens`. These belong to Messages API requests, and the Agent SDK options object offers no fields for them in either language. The available alternatives are the effort level and a spend cap. A component that requires those three parameters directly will call the Messages API.